A recipe and menu planner for restaurants launched months ago with customers paying for their own Claude usage. Now the team wants background jobs that use each restaurant's token, but it holds no way to renew those tokens. An engineer suggests disconnecting everyone and starting over.

Disconnecting is the wrong move. In Linked billing (beta, Claude API), refresh tokens get new access tokens without asking the customer again, and they depend on the app's **Offline access** setting. It is best enabled before customers link. Enabled later, it requires each linked restaurant to approve again, with no unlinking beforehand.

The team turns on **Offline access** on the **Permissions** tab and sends each restaurant through the same approval, using its existing user profile and asking for `billing:attribution offline_access`. It then replaces the stored connection ID with the new one from the code exchange.